OAuth appears as an authentication option for just one Model Context Protocol (MCP) server type in the plugin-dev comparison for Claude Code plugins: SSE (Server-Sent Events), which also accepts headers. Headers serve HTTP and WebSocket, while environment variables serve stdio, the local process type. On recovery, automatic reconnection belongs to SSE and WebSocket, a process respawn brings stdio back, and the matrix marks reconnection as N/A for HTTP.